Batch is the service tier Anthropic recommends for asynchronous workflows on the Claude API. Two kinds of work suit it: jobs that can wait, and jobs that benefit from being outside your normal capacity. It sits beside Standard, the default tier for everyday use, and Priority Tier, which only organizations with an existing capacity commitment can use. Service tiers as a whole are a legacy feature.